**`SpendLimits.Delete` in the Anthropic Go SDK (beta)**

`client.Beta.Organization.SpendLimits.Delete` deletes one organization spend limit. The signature in the Anthropic Go SDK has two arguments, a `context.Context` and a `spendLimitID` string, with no params struct. This beta method sends DELETE /v1/organizations/spend_limits/{spend_limit_id} and returns `(*anthropic.BetaOrganizationSpendLimitDeleteResponse, error)`, so its result type differs from the `*anthropic.BetaSpendLimit` that `Get` and `Set` return.

```go
res, err := client.Beta.Organization.SpendLimits.Delete(ctx, spendLimitID)
// res: *anthropic.BetaOrganizationSpendLimitDeleteResponse
```